After a plan is approved, a frontend engineer wants his Claude Code terminal session to land in `acceptEdits` mode, but only for that session, with nothing written to his settings. His `PermissionRequest` hook, a shell command that auto-approves the `ExitPlanMode` tool, currently restores whatever permission mode was active before planning.

The hook can choose a specific mode by returning a `setMode` entry in the `updatedPermissions` array of its decision. Giving the entry `destination: "session"` applies the mode without saving it to a settings file. He replaces the hook's `command` line with this one, which needs `jq`:

```json
"command": "jq -c '{hookSpecificOutput: {hookEventName: \"PermissionRequest\", decision: {behavior: \"allow\", updatedInput: .tool_input, updatedPermissions: [{type: \"setMode\", mode: \"acceptEdits\", destination: \"session\"}]}}}'"
```

The matcher stays `ExitPlanMode`, so other permission prompts aren't auto-approved by this hook.